The Ubersuggest plugin for Claude has a feature area called projects and rank tracking. According to its marketplace listing, users can create projects, add tracked keywords and competitors, check ranking positions over time and review suggested SEO (search engine optimization) opportunities. The plugin's tools include `create_project`, `get_project`, `add_project_keywords` and `add_project_competitors`.